A backend developer sets a compaction window for his whole team with the environment variable `CLAUDE_CODE_AUTO_COMPACT_WINDOW`. One research subagent should compact sooner than that, so he gave it a smaller `autoCompactWindow`, but on his older Claude Code build the subagent's setting did nothing.

Claude Code 2.1.312 changed this interaction. A subagent's `autoCompactWindow` now lowers the window set by `CLAUDE_CODE_AUTO_COMPACT_WINDOW`; previously it had no effect when that variable was set. The change works in one direction only: the subagent's value still never raises the window. After updating, his smaller value for the research subagent takes effect, while a larger value on any subagent leaves the team-wide window from the environment variable in place.